An eval audit finding is a single item in the report produced after checking whether an eval (test cases, runner and grader for comparing models or prompts on the Claude Platform) is sound. Each finding states three things: what was observed, why it might matter, and one concrete change. Its wording is that of an observation or suggestion, using phrases like "Something worth looking at is..." or "you might consider..." in preference to "this is wrong." After the finding is delivered, the eval's owner decides what to do about it.